User text that trails every tool result forms a pattern in the conversation history, and Claude follows it by ending its turn, leaving an empty Messages API response. Suppose the assistant message held `{"type": "tool_use", "id": "toolu_123", "name": "calculator", "input": {"operation": "add", "a": 1234, "b": 5678}}`. The reply should contain only the `tool_result` block, as the second Python form shows.

```python
# INCORRECT
{"role": "user", "content": [
    {"type": "tool_result", "tool_use_id": "toolu_123", "content": "6912"},
    {"type": "text", "text": "Here's the result"},
]}

# CORRECT
{"role": "user", "content": [
    {"type": "tool_result", "tool_use_id": "toolu_123", "content": "6912"}
]}
```